**We built our `pause_turn` handling from another Claude feature's instructions months ago. After enabling Resumable Messages, do we run those steps first and then resume?**

No, don't combine the two. When a request enables Resumable Messages, a Claude API beta (header `resumption-2026-10-08`), its rules replace the steps that other Claude Platform features give for the same stop.

The replacement applies per request, to those that enable the feature. For such a request, handle the stop the Resumable Messages way: send the appended blocks and the resumption token, and change only the permitted fields, such as `max_tokens` or `stream`. A `pause_turn` stop without a token shows a `resumption` field of type `unavailable` in `stop_details`.